A conference organizer named Priya is finishing the printed program and has three long registration addresses that won't fit neatly on the page. She also wants to give one of them a name so she can recognize it later.

With the Linkly plugin for Claude installed, she can use its `/shorten` command. The command shortens one or more URLs with Linkly, so all three addresses can be handled with it, and it optionally lets her name the link. Naming is not required, so she can skip it when she only needs a shorter address.

The `/shorten` command comes with the Linkly plugin from the Claude marketplace, which creates branded short links, tracks click analytics, and is powered by the official Linkly MCP connector.